**Matching a chart to the data in a slide deck**

Putting data on a slide as a chart involves deciding which chart suits that data. Anthropic's changelog says that one of its products makes this choice for the person building a deck, selecting a chart according to how well it fits their data. The product is Claude for PowerPoint, which also builds several slides at once so that a full deck comes back sooner.